Priya maintains a payments library and wants to look for security bugs in it. She would like to watch the work as it happens and then read the results without switching to another tool.

The Claude Security plugin for Claude Code puts a team of agents to work as security researchers on a codebase, and its `claude-security` command has a flag for what she wants. With `--tui`, the command starts a scan of her repository and shows the progress in a full-screen view in her terminal.

```
claude-security --tui --provider anthropic
```

When the scan ends, she stays where she is, because the findings appear in that same view. One command therefore covers starting the scan, following it and reading what it found.